**Config file has `temperature: 0.2` and `top_p: 0.9`. Will those survive when the OpenAI SDK targets Claude Mythos Preview?**

Neither will. Through the OpenAI SDK compatibility layer of the Claude API, Claude Mythos Preview returns a 400 error for a `temperature` below 1 or for any `top_p` other than `0.99`. Your 0.2 and your 0.9 would each trigger it. The same restriction applies to Claude 4.7 and later models.

Leave both fields out of the request instead of hunting for values that pass. In Python, with an OpenAI `client` pointed at `https://api.anthropic.com/v1/`:

```python
response = client.chat.completions.create(
    model="claude-mythos-preview",
    messages=[{"role": "user", "content": "Explain binary search."}],
)
```

Make sure your config loader drops the two keys entirely for these models.